Spend that produces no conversions can sit in a keyword, an ad set, a placement or an ASIN, Amazon's product identifier. Surfacing those items, flagging abrupt cost-per-click or conversion-rate changes, and setting performance against earlier periods together make up a wasted-spend and anomaly analysis. The Claude marketplace plugin that provides it, reading data without altering any campaign, is Adspirer Marketing Analytics & Attribution.